Marisol is a freelance developer who keeps several remote Linux machines for her experiments. She is tired of leaving her conversation with Claude each time she needs to set one up or look after it, and she wonders whether Claude could handle that work for her.

The Claude marketplace lists a plugin called Sprites, with the tagline "Let Claude manage your Sprites". A Sprite, according to the listing, is a hardware-isolated execution environment for arbitrary code, described as a persistent Linux computer. The plugin works through an MCP server, and the listing says this server gives full access to create and manage all of a user's sprites "in a safe way". To start, Marisol can use the "Add to Claude" link on the plugin's marketplace page, which opens in a new tab.